**Our Compliance API Security posture check pages us every day about the same "probably cleared" control. Is that intended?**

It isn't. That case is decision-table row 15, which gets a placeholder (a stand-in record keyed on the control alone) and one review flag. While that placeholder is unresolved, flag nothing more for the control. The same holds for row 9 (accepted-risk activity, `attestation` `null`, `status` `passed`, `matches_profile`, or `exceeds_baseline`) and row 11 (missing `control_failed` attestation). Any one of three events resolves these placeholders: a newer activity arrives from the Activity Feed, the attestation shows in the Security posture endpoint's response, or two runs in a row fit a different row.